**Minutes: documentation tooling group, agenda item on Claude Opus 4.6**

*Present:* Amara, Jun, Leif

**1. Hosting.** Jun reported that the manual generator will move from the Claude API to Microsoft Foundry and asked whether the model string changes. It does not. `claude-opus-4-6` is the ID on both, as well as on Claude Platform on AWS and on Claude Models on Google Cloud, whether Google managed or Anthropic managed. Of the six platforms, only Amazon Bedrock differs.

**2. Long manuals.** Leif wants one response of about 150,000 words, which is roughly 200k tokens. Amara pointed out that a synchronous Messages API call to Claude Opus 4.6 is limited to 128K output tokens. Going higher means using the Message Batches API with the beta header `output-300k-2026-03-24`, which permits up to 300K. Leif will prototype this on the Claude API.

**3. Cheaper models for short pages.** The group compared base prices per million tokens, input then output. Claude Opus 4.6 costs $5 / $25, Claude Sonnet 5.6 costs $2 / $10, and Claude Haiku 5.5 starts from $0.10 / $0.50. Both cheaper models match the 1M context window and 128K max output, and both default to `medium` effort on the Claude API. Their reliable knowledge cutoffs are October 2026 for Sonnet 5.6 and June 2026 for Haiku 5.5.

**4. Caution on context size.** Amara noted that equal token limits do not mean equal amounts of text. Models before Claude Opus 4.7, Claude Opus 4.6 included, hold about 750k words in 1M tokens. The current tokenizer, introduced with Claude Opus 4.7, holds roughly 555k words, or 2.5M Unicode characters.

**Actions.** Jun will measure our largest input in words. Leif will report on the batch prototype.